Nadia, a platform engineer, mounts one `~/.claude` directory into several containers and polls `claude agents --json` to see what is active. A session she knows is working sometimes doesn't show up in the output.

The cause lies in `~/.claude/sessions/`. Claude Code keeps small files there for every running session, one of which serves to detect concurrent sessions and crashes. Each file is removed as its session exits, and leftovers from a crash can be cleared when a later session starts.

Those files don't reveal whether a session on a different machine or in a different container is alive. When `~/.claude` is shared across machines or containers, `claude agents --json` can therefore omit a running session. Nadia's script shouldn't treat a missing entry as proof that the session has stopped.